An analytics dashboard for a travel-itinerary builder reports that most failed attempts to connect a Claude organization were "refusals." The number comes from matching the text of `error_description`, and the growth team is ready to rewrite its onboarding copy.

The metric is misleading. With linked billing, a beta feature of Claude Platform OAuth, four different `access_denied` causes share the description `the user declined the request`: a click on **Cancel**, an approval page with no organization to offer, a **Who can link** setting that reads "only" after the developer's organization name, and a person missing from **Test users** while the app isn't live. The text can't reveal which one happened.

One description does call for its own branch. `the request cannot be approved for this organization` means that the selected organization can't approve the app, and the person should be asked to select another.